An analyst looking for annual reports, news and media, economic data and research, or expected default frequency can find all four named in one Claude marketplace data list. The same list covers Moody's Ratings credit ratings and research, detailed global entity financials, entity hierarchies and ownership structures, and global entity firmographics and identifiers. These eight data categories are what Moody's Credit MCP says its data includes.